From the moment of the unlink until your code exchange for the new approval, nothing can be billed to the customer, and such requests are refused. That gap can't be skipped by approving first, since the approval page lists just the currently linked organization while the link lasts. Line up an Admin or Billing member of the target organization, then unlink and relink, reusing the profile and scope. This is the way to move a customer between Claude organizations in Linked billing, part of the Claude Platform OAuth beta.